**Q: The weather icons in Token Weather are plain text symbols and not emoji, as far as I can tell. Was that deliberate?**

It was. The first version of the Token Weather mod for Claude Code used emoji for its icons, but they weren't in the font of the terminal used for testing. The mod switched to single-width text symbols, which according to its README line up in any terminal font. The five symbols it uses for context-window forecasts are ☀ for Clear, ☁ for Cloudy, ☂ for Showers, ☇ for Storm and ↯ for Compact soon.